Project sharing in Claude Cowork is available on Team and Enterprise plans, and it works the same way as sharing projects in Claude. A user can give people in the organization "Can view" or "Can edit" access to a project, then change or remove that access later. Group sharing is in beta for Enterprise plans. Sharing covers classic projects; projects on the new version of projects (beta) can't be shared.